**Standards behind MCP authorization**

Model Context Protocol (MCP) authorization, version 2026-07-28, implements a selected subset of features from these specifications, aiming for security and interoperability while staying simple:

- OAuth 2.1 (draft-ietf-oauth-v2-1-13)
- OAuth 2.0 Bearer Token Usage (RFC 6750)
- Authorization Server Metadata (RFC 8414)
- Dynamic Client Registration (RFC 7591), deprecated in MCP
- Resource Indicators (RFC 8707)
- Protected Resource Metadata (RFC 9728)
- Authorization Server Issuer Identification (RFC 9207)
- OAuth Client ID Metadata Documents (draft-ietf-oauth-client-id-metadata-document-00)
- OpenID Connect Discovery 1.0
- OpenID Connect Dynamic Client Registration 1.0